# How to move a computer use integration to Claude Haiku 5.5

Claude Haiku 4.5 offers computer use through the `computer_20250124` tool, enabled by the `computer-use-2025-01-24` beta header. Claude Haiku 5.5 rejects a Messages API request that declares that tool with a 400 error and provides computer use through the `computer_toolset_20260801` toolset. Follow these steps.

1. **Remove the old header.** Stop sending `computer-use-2025-01-24`.

2. **Swap the `tools` entry.** Replace the `computer_20250124` entry with the toolset:

   ```json
   { "type": "computer_toolset_20260801" }
   ```

3. **Decide about zoom.** The toolset has zoom enabled by default. An environment that has no zoom implementation should switch it off:

   ```json
   {
     "type": "computer_toolset_20260801",
     "configs": { "zoom": { "enabled": false } }
   }
   ```

4. **Check for the fine-grained streaming header.** Any request that combines the `fine-grained-tool-streaming-2025-05-14` beta header with a toolset entry fails with a 400 error. Delete the header. Then set `eager_input_streaming: true` on each user-defined tool (one that your own code defines) that needs fine-grained streaming.

5. **Update the rest of the request and the agent loop.** The toolset calls for further changes beyond the `tools` entry. They are the ones Anthropic describes under "Migrate from `computer_20251124`", and they apply here even though the starting tool is `computer_20250124`.

6. **Set the model ID.** On the Claude API it is `claude-haiku-5-5`.

Amazon Bedrock users have a second option. There, Claude Haiku 5.5 accepts the `computer_20251124` tool as well as the toolset, and that tool goes with the `computer-use-2025-11-24` beta header. The two tool versions are easy to confuse: `computer_20251124` works with Claude Haiku 5.5 on Amazon Bedrock, while `computer_20250124` returns a 400 error.